**How to skip, pause and resume ip-legal setup**

These steps apply to the cold-start interview of the ip-legal plugin (Anthropic's claude-for-legal repository), which writes your practice profile, the configuration file that describes your IP practice.

1. **Skip a document you don't have at hand.** When asked for an upload or seed document, you can paste it, give a file path, or reply "skip for now." Skipping leaves a flagged gap in the profile. The skill directs Claude to state when a typed answer is needed and to wait for it before continuing.

2. **Stop partway through.** Say "pause", "stop" or "let me come back to this". A partial configuration is saved to `~/.claude/plugins/config/claude-for-legal/ip-legal/CLAUDE.md`, with this comment at the top:

```
<!-- SETUP PAUSED AT: [section name] — run /ip-legal:cold-start-interview to resume -->
```

   Fields you haven't answered yet are marked `[PENDING]`, a marker kept distinct from `[PLACEHOLDER]`.

3. **Come back later.** Run `/ip-legal:cold-start-interview` again. On finding the paused file, Claude is instructed to say where you stopped and ask, "Pick up where we left off, or start over?" Questions you already answered are not to be asked a second time.

4. **Review what is still open.** Before the profile is written, you should receive a list of questions that were skipped or answered with placeholders. Three items get particular attention: the enforcement posture, the approval matrix and the portfolio list. You then choose whether to fill them now or leave them as placeholders.

The last step exists because the skill prohibits silent gaps. A placeholder in the finished profile must reflect your deliberate decision to skip, not a question that scrolled past unnoticed.